**People here keep building dashboards with Claude and passing them around. Is there one place where I can see all the shared ones and who owns each?**

There is, in your organization settings on Claude Team and Enterprise plans. Dashboards built from the Data template are Claude Data artifacts, a type that also includes data stories, narrated short videos, and letters built from a data warehouse or connected apps. Go to Organization settings > Artifacts, find Published artifacts, and filter Type to Data. The filtered list shows every shared Claude Data artifact with its owner and its visibility.